**`events.send` with a `system.message` payload (Python SDK)**

`client.beta.sessions.events.send` accepts a session ID and an `events` list. Placing an object with `"type": "system.message"` in that list sends system-level context to a Claude Managed Agents (beta) session. The object's `content` is a list of text items. The call works only if the session's model supports mid-conversation system messages.

```python
client.beta.sessions.events.send(
    session.id,
    events=[
        {
            "type": "system.message",
            "content": [
                {
                    "type": "text",
                    "text": "The user's current timezone is America/New_York.",
                },
            ],
        },
    ],
)
```